Yuki is a backend engineer at a fintech startup with no designer. Before tomorrow's meeting she needs something visual to show how a settings screen might look.

Claude Code's `/design` command fits. She runs it with a brief that names what she wants drawn:

```text
/design a settings screen for a mobile banking app
```

Claude drafts the design as artboards on one canvas and publishes that canvas as a Claude Design artifact on claude.ai.

The `/design` command requires Claude Code v2.1.265 or later. Since it starts the Design template, Yuki's session also needs artifacts available, which are offered on Pro, Max, Ultra, Team, and Enterprise plans. On Team and Enterprise plans the template must be turned on for her organization, and on Enterprise plans with custom roles her role must include it.